**Q: I assumed I had to POST some JSON like a status field to switch a Claude API key off. Can you show me the actual curl command?**

You don't need JSON for this. The Claude API's Disable API Key endpoint identifies the key through the URL, and this call sends no request body:

```bash
curl https://api.anthropic.com/v1/organizations/api_keys/$API_KEY_ID/disable \
    -X POST \
    -H 'Content-Length: 0' \
    -H 'anthropic-version: 2026-10-21' \
    -H "Authorization: Bearer $ANTHROPIC_API_KEY"
```

Set `API_KEY_ID` to the ID of the key being disabled, and `ANTHROPIC_API_KEY` to the credential that authorizes the request. The `Content-Length: 0` header declares the empty body. Once disabled, the key is `inactive` and requests that use it are refused until it is enabled again.